A support team lead at a bicycle retailer starts dozens of agent sessions a day, one per customer case. To remember which is which, he keeps a spreadsheet that pairs each session ID with a short note about the case.

That note can go on the session itself. When creating a session with Claude Managed Agents on Amazon Bedrock through the beta endpoint `POST /anthropic/v1/sessions`, the optional `title` body parameter sets a human-readable session title. It accepts a string of up to 500 characters, or null.

```json
{ "title": "Warranty question: cracked rear rack, order 4471" }
```

For structured values, the same request has a separate `metadata` map, limited to 16 pairs with keys up to 64 characters and values up to 512 characters.